**What does "Can't verify this document" mean in Claude for Excel?**

*My workbook has a password on it and the Claude pane shows this message. I don't think it even has a blocked label.*

The message doesn't say the label is blocked. In Claude for Excel, PowerPoint, and Word, "Can't verify this document" appears when Claude cannot read the document's Microsoft Purview sensitivity label, and password protection is one possible cause. It is part of sensitivity label blocking, available on Enterprise plans. If the screen offers "Try again", select it. If you are working on the web, open the document in the desktop app. When neither applies or helps, use a different document or ask your admin.